**Decision guide: when a Clinical Trial Forecast report part is too long**

The Clinical Trial Forecast skill in anthropics/life-sciences uses the prompt `condense_part.md` to have Claude cut one report part to a hard word ceiling. These questions cover the choices that the prompt settles.

**Which material deserves the words?** Consult the ranking that the prompt provides of where the forecast's uncertainty sits. Steps whose parameters lead the ranking are load-bearing, and the word budget is allocated by that load.

**Is the part a Summary?** If so, the only permitted method is removing entire bullets or sentences that carry lower load. The sentences left behind must not be made shorter.

**Is the part still above the ceiling after keeping, merging, deleting and compressing?** The last step is to reduce the remaining subsections proportionally to their load. The headline table is exempt and is never shortened.

**Could the cut go wrong?** The prompt lists four failures that cause rejection, and in each case the part stays at its current length:

- The output is no shorter than the input.
- The output cuts too much.
- The output loses more than half of the figures.
- The output does not begin with a heading.

**What if the result is shorter but still too long?** An output that remains over the ceiling is given another round, with a limit of three.